A furniture marketplace needs descriptions for a backlog of listings. The developer's script sends one Claude request per item in a long loop, and he would prefer to submit them as a group, each labeled with its listing.

Batch processing fits, and the Anthropic Python SDK provides it under `client.messages.batches`. The `create` method takes an array called `requests`. Every entry has a `custom_id` identifier and a `params` object holding the same parameters as the standard Messages API, so his existing request bodies carry over:

```python
from anthropic import Anthropic

client = Anthropic()
client.messages.batches.create(
    requests=[
        {
            "custom_id": "listing-101",
            "params": {
                "model": "claude-opus-5-6",
                "max_tokens": 1024,
                "messages": [{"role": "user", "content": "Describe an oak desk."}],
            },
        },
        {
            "custom_id": "listing-102",
            "params": {
                "model": "claude-opus-5-6",
                "max_tokens": 1024,
                "messages": [{"role": "user", "content": "Describe a rattan chair."}],
            },
        },
    ]
)
```

Here each `custom_id` carries the listing number.